`/voice hold` enables Claude Code voice dictation in hold mode, where you record by keeping `Space` pressed. Run it if holding `Space` just piles up spaces in the prompt, since that suggests dictation is off. A different symptom needs a different command: one or two spaces followed by nothing means dictation is on but hold detection isn't triggering. Hold detection needs key-repeat events from the terminal and can't notice a held key when key-repeat is disabled at the OS level. `/voice tap` switches to tap mode, which has no key-repeat requirement.